Reports, households, accounts and current value are the subjects named by the tools that give Claude access to Orion Connect, Orion's portfolio accounting solution. Three names refer to reports: `orion_connect_list_reports`, `orion_connect_get_report_parameters` and `orion_connect_generate_report_rb3`. Five refer to households or accounts: `orion_connect_search_households`, `orion_connect_search_accounts`, `orion_connect_list_household_accounts`, `orion_connect_get_household_address` and `orion_connect_lookup_account_owner`. The remaining one is `orion_connect_get_current_value`. Together these are the nine Orion Connect tools of the Orion plugin for Claude.